**Selection context in the Claude Code JetBrains plugin**

Selection context is the plugin feature that shares the IDE's current selection or tab with Claude Code. The sharing is automatic, so a developer in IntelliJ IDEA, PyCharm or another supported JetBrains IDE doesn't have to paste the highlighted code into the prompt. Individual files can be left out: a `Read` deny rule excludes a file from this sharing.